Blog posts in the Confluence Cloud REST API have the same shape as pages, with the resource name swapped, according to the endpoint reference in the confluence-api skill of Anthropic's claude-tag-plugins repository. The list call accepts the params that the page list accepts, and update and delete follow the version rules that pages follow. The create body omits one field that pages have: a blog post takes no `parentId`.

```
GET        /api/v2/blogposts
POST       /api/v2/blogposts        {"spaceId","status","title","body":{...}}
PUT/DELETE /api/v2/blogposts/{id}
```